**Q: I pushed a manifest fix for our Claude Office add-in and can't wait three days for it to reach users. Is there a faster route?**

Redeploy the add-in with a fresh `<Id>`. Updates through M365 Admin Center can take up to 72 hours. According to the debug command in Anthropic's claude-for-msft-365-install plugin, a new UUID forces Admin Center and every client to treat the add-in as brand-new. That puts it under the 24-hour SLA for fresh deployments, and it usually arrives much faster. The command calls this the "nuclear option."

Generate a UUID on macOS or Linux:

```bash
uuidgen
```

Or in PowerShell:

```powershell
[guid]::NewGuid()
```

Then edit `manifest.xml`, replace the text inside `<Id>` with the new value, and re-upload the manifest.